**I'm new to the Zoom plugin for Claude. I think plan-zoom-integration points to a few sibling skills, and also to some file about connected tools. Have I got that right?**

You have. The plan-zoom-integration skill, part of the partner-built Zoom plugin in Anthropic's knowledge-work-plugins repository, lists four related skills: start, setup-zoom-oauth, build-zoom-meeting-app, and build-zoom-bot. According to the plugin's README, start routes an app idea to the right product and build path, setup-zoom-oauth chooses the auth model, scopes, and redirect flow, build-zoom-meeting-app builds an embedded or managed meeting flow, and build-zoom-bot builds bots, recorders, and real-time meeting processors. The file you're thinking of is CONNECTORS.md. The skill sends you there if you see unfamiliar placeholders or need to check which tools are connected.